**Q: My spreadsheet is patchy. Some rows have no cost, some no supplier, some not even a name. What happens to those rows in the inventory planner?**

A: The inventory-planner skill in Anthropic's Small Business plugin has a fallback for each of those gaps. With no item name, it uses the SKU and says that the name is missing. With no unit cost, it reports units only for that item, without dollar figures on the buy list, and says why. With no vendor, it groups the item as "vendor unknown" and asks you. With no pack size or MOQ (minimum order quantity), it rounds to whole units and notes that this was not applied. Unit price is optional, though useful for overstock cash and margin context.